An architecture firm on the Claude Team plan is moving its mail and files off Google, and Hannah, an Owner of the organization, wants Claude to stop offering those links to staff. Asking each employee to switch them off would be slow.

On Team and Enterprise plans, Owners and Primary Owners can disable the Google Workspace connectors, which link Claude to Gmail, Google Calendar, and Google Drive, for the whole organization. Hannah does this in Organization settings > Connectors.

An individual who simply prefers not to use one of them has a smaller control. Users can disable specific tools from the chat interface by clicking the plus sign, hovering over "Connectors," and toggling a connector off.